# Design note: cache-friendly layout for a triage agent on Claude Sonnet 5

**Context.** The agent labels issues over a long Claude API session with the 5-minute prompt cache. It needs a short status line that changes on each request. Partway through, it also needs to move from low to default effort and gain one tool. The decisions below rest on Anthropic's measurements of a triage agent on Claude Sonnet 5.

**Decision 1: the status line goes last.** It is appended to the newest user turn, after the final cache breakpoint (the marker that closes a cached prefix). On a 20-issue job, 25 tokens in that position produced a run cost of $0.59 USD.

*Rejected:* opening the system prompt with it. That layout cost $4.24 USD per run with zero cache reads, so the job was more expensive than with no caching at all. A later re-run gave $4.28 USD for the front position and $0.61 USD for the end.

**Decision 2: both setting changes wait for compaction.** Compaction summarizes the conversation once the prompt passes a trigger, 80,000 tokens in the measured agent. The effort switch and the new tool are sent together on the first request after the first compaction.

*Rejected:* applying them mid-session. That added $0.20 USD per session relative to the boundary timing (95% confidence interval $0.11 USD to $0.29 USD).

**Quality check.** Accuracy came out at 14.2 of 20 labels on average with no changes, with mid-session changes and with changes right after compaction. Only the cost moved.

**Porting caution.** In a separate test on Claude Opus 5.5 and Claude Fable 5.2 with adaptive thinking and `prefix_mismatch_behavior` set to `"error"`, adding a tool after a compaction returned a 400 error when the earlier reply with its thinking block was sent back.